**Reading many sources in parallel and combining the results**

When a question has its answers spread over docs, issues, and changelogs, Claude Code can send multiple reader agents out at once and synthesize their results. For a tightly scoped question, describe it in a prompt, such as asking for a workflow that compares how three competitors handle rate limiting by reading their public docs and recent changelog entries in parallel. Claude then writes and runs a dynamic workflow, a script that orchestrates subagents. The ready-made option for this fan-out-and-synthesize research is the bundled `/deep-research` workflow.